Imagine a script that totals a day of Claude API token usage by reading only the top-level counts of each response. For requests in which a step such as compaction ran on the server, that method is incomplete, because the step's tokens are itemized separately. The script should look for that itemization when the response includes it and sum the entries. Its location in the response is `usage.iterations`.